**I'm new to this and want Claude to fit a regression, plot it and maybe do some symbolic algebra. Which Python libraries does the code execution tool already have for that?**

All three tasks are covered. The Claude API's code execution tool runs Python 3.11 in a sandboxed container, and these libraries are among the pre-installed ones:

- For data science, it has pandas, numpy, scipy, scikit-learn and statsmodels.
- For visualization, it has matplotlib and seaborn.
- For math, it has sympy and mpmath.

Claude could fit the regression with statsmodels or scikit-learn, draw the plot with matplotlib or seaborn, and handle the algebra with sympy. The container has no internet access, so other packages cannot be installed at runtime.